**Q: I'm new to Zoom development and keep seeing "AI Companion features" mentioned. Which features does the Meeting SDK actually recognize, and what are they called in code?**

Three features, each identified by a constant, appear in the AI Companion reference of the partner-built Zoom plugin for Claude in Anthropic's knowledge-work-plugins repository. `QUERY` is the Query feature, which lets people ask AI Companion questions during the meeting. `SMART_SUMMARY` is Smart Summary, which auto-generates a meeting summary. `SMART_RECORDING` is Smart Recording, which highlights key moments in the recording. On Android, with `aiController` holding the meeting's `InMeetingAICompanionController`, you can test for one of them like this:

```java
boolean hasSummary = aiController.isFeatureAvailable(AICompanionFeature.SMART_SUMMARY);
```